**My logging proxy saves every header by default. Which ones should survive into a preserved-thinking capture?**

Only `anthropic-beta`. A capture for diagnosing preserved thinking on the Claude API (the check, on models such as Claude Fable 5.1, that a `thinking` block's preceding conversation is unchanged) holds the request body plus that one header. Filter out `x-api-key` and `Authorization`; they must never be stored.

The replay script `drop_block_probe.py` reads nothing else from a capture, and it warns when a capture carries a credential. It authenticates separately against `/v1/messages` with `ANTHROPIC_API_KEY` or `ANTHROPIC_AUTH_TOKEN`. The probe is first-party only and cannot replay captures taken on Amazon Bedrock or Google Cloud Vertex AI.